`/v1/organizations/usage_report/messages`, the usage endpoint of Claude Platform's legacy Usage and Cost API, measures four kinds of tokens: uncached input, cached input, cache creation and output. Tokens are not the only thing it reports. The endpoint also tracks how much an organization uses server-side tools, with web search as one example. It is supported for Claude Console organizations.